A night-shift nurse finishing law school is asked how many hours a week she can study, and she considers giving the number she wishes were true. The question comes from the study-plan skill in the law-student plugin of Anthropic's claude-for-legal repository, and the skill explains why an optimistic answer backfires. It does not schedule the student's life. The hours available are whatever the student reports, and the plan is built on that figure.

Its warning reads: "If you overstate, the plan will break in week 2. Be honest." Her answer becomes a value in `study-plan.yaml`, as in the skill's sample:

```yaml
hours_per_week: 25
days_per_week: 6
```

The skill also tells Claude to sanity-check weekly hours against the life constraints the student has stated, so she should mention her shifts along with a realistic number.